Advisor billing in Claude Managed Agents (beta) follows the advisor model, meaning the model set in the `advisor` member of the `multiagent` block and consulted mid-turn by the primary thread. Each consultation is charged at that model's rates. Its tokens are reported in the usage of the advisor thread and are also part of the session's totals. Prompt caching for the advisor happens automatically; there is nothing to configure, and the member has no `caching` field.